A business development rep books many first conversations with people her company has never spoken to. She wants today's calls recorded in Salesforce and worries about the strangers on her calendar, who have no CRM entry for a call to attach to.

Claude in Chrome (all paid plans) brings such cases to her when it logs calls from Google Calendar. In the Claude Academy example, a discovery call with NewCo had an attendee, alex@newco.io, whose email matched no Salesforce contact. Claude marked that meeting "Needs input" and offered three options: create a new contact record, log the activity against the Account only, or skip the call. She picks one for each unmatched meeting, and once she confirms and supplies the remaining summaries, Claude shows the complete batch for final review.